**Q: I put `"name": "text_editor"` in my tools array for an edit-and-test loop with Claude. Did I get that right, and what handles the tests?**

The name is `str_replace_based_edit_tool`; `text_editor` appears only in the type string. Tests go through the bash tool. On the Claude API, the pair looks like this:

```json
{
  "tools": [
    { "type": "text_editor_20250728", "name": "str_replace_based_edit_tool" },
    { "type": "bash_20250124", "name": "bash" }
  ]
}
```

The text editor tool reads and modifies files, and bash runs tests and build commands. Together they form the canonical software-development loop: inspect the code, make an edit, run the tests, repeat. Both are client-executed, and an agent working on untrusted code should have a constrained working directory and a command allowlist.